The signature check finally passes in a community-garden plot manager, and the developer wires the next line of code to create a session for the gardener who logged in with a Claude account.

A step is missing between those two lines. In Sign in with Claude, a Beta Service that can change during the beta, Anthropic signs each ID token with ES256 or RS256 so that the app can check that the token is real. A passing signature does not finish the job. Once it passes, the app goes on to check the ID token's claims, the values that the token carries. The order for the garden app is signature first, then claims, and session creation moves after both. This holds whether a library verified the signature or the developer's own code did.